**Q: We edited a customer's EFS user profile twelve days ago and now spotted something else to adjust. Okay to change it again, or repoint it at their sister company?**

Neither, for now. A user profile marked for Enterprise Frontier Safeguards (EFS) shouldn't change, and when a change is necessary, it shouldn't happen more than once in any 30-day period. At twelve days you're inside that window, so wait.

Repointing is out at any time. Your mark covers only the customer it was made for, so the profile isn't reused for another customer. If the sister company is a separate customer, it needs its own profile. The rule is a single profile per customer, with one exception: a customer who serves Claude to their own customers needs two.